**Q: Batch limit and advisor swap for Claude Sonnet 5.6: same set of starting models?**

Nearly; they differ by one model.

| Step | Starting models |
| --- | --- |
| Limit batch requests to 128,000 output tokens | Claude Sonnet 5.5, Claude Sonnet 5, Claude Sonnet 4.6, Claude Haiku 5.5 |
| Replace any advisor that the model rejects, and expect encrypted advice | Claude Sonnet 5.5, Claude Sonnet 5, Claude Sonnet 4.6, Claude Haiku 5.5, Claude Haiku 4.5 |

A move from Claude Haiku 4.5 therefore includes the advisor step without the batch step. Neither one appears on the checklist for Claude Sonnet 4.5 or Claude Sonnet 4.